Claude Cowork, in the words of HubSpot's Kolin Koehl, "is not just a tool for PMs, it's a new way to get product work done." Koehl, Sr. Director of Product Management and GM of Service Hub, told Anthropic that HubSpot keeps a Slack channel where product managers share their AI experiments. After Cowork rolled out, Koehl said, PMs filled that channel with demos of how they set up their "Cowork brain" and which workflows they were executing. Koehl called the learning "contagious."